While drawing an architecture diagram for a dairy cooperative's milk-collection tools, an engineer needs to mark where each private key will live once claude.ai can reach those tools.

The connection is a Claude Enterprise MCP tunnel. Its proxy, `mcp-proxy`, presents a server certificate from a certificate authority (CA) that the tunnel trusts, and the location of the CA key depends on the certificate option:

- **Your own server certificate:** the CA key stays out of the deployment.
- **Your own CA:** you create the CA, and its key is in the deployment.
- **Setup token:** the CA key is in the deployment too.

If the diagram must show no CA key in the deployment, only the first option works. The engineer then takes on three jobs: creating a dedicated CA, issuing the server certificate, and renewing it.